**Q: A memory-store mount error killed the job on our self-hosted worker. We've fixed the mount. How do we get the Claude Managed Agents (beta) session picked up again?**

Send it a `user.interrupt`. When a worker in a self-hosted environment fails the work item it claimed, the session sits `idle` with `stop_reason: requires_action`, and no error event appears to tell you so. In that state the interrupt re-queues the work for the next worker claim. In TypeScript:

```ts
await client.beta.sessions.events.send(sessionId, {
  events: [{ type: 'user.interrupt' }],
});
```

This is a special case. Interrupting a session that is already `idle` is normally a no-op; the re-queue effect belongs to a self-hosted session whose worker failed its claimed item, with a memory-store mount error being one example of such a failure.